**Two agents in production: one writes research reports, the other answers hard questions with exact answers. Which gains more from a time-aware prompt?**

Anthropic's numbers favor the research workload, at a price in quality. A single Claude Opus 5.5 agent at `medium` effort got the "Time matters here" sentence and an `[elapsed 252s]`-style clock. On DRACO, a rubric-graded deep-research benchmark scored 0 to 100, the typical task took 47% less time at 60% lower cost, and average cost per task dropped from $1.13 USD to $0.44 USD. Its score fell 4.1 points (95% interval 2.9 to 5.2 lower).

On Humanity's Last Exam (HLE), which has exact reference answers, the typical question took just 14% less time at 9% lower cost.